A bioinformatics tool lets researchers hand an agent a dataset and have it write and run analysis scripts. The developer needs to know where those commands execute and whether two researchers' jobs would land in the same container.

In Claude Managed Agents (beta), `bash` and the file tools run in the sandbox. In a cloud environment, every session receives its own isolated Linux container, so two analysis sessions do not share one.

Three limits govern these tools: environment networking, the tool set, and permission policies. The developer can use environment networking to restrict which hosts the scripts reach, keep the tool set to what analysis requires, and apply permission policies to the tools that remain. Other tools run elsewhere: `web_search` and `web_fetch` run on Anthropic's servers, and custom tools run in your application.